**Leaving a worktree that Claude Code has kept**

You can get out of a worktree immediately even when Claude Code keeps it: tell Claude to exit the worktree without removing it. This request applies when something is still running, when the reason involves teammates that started in the worktree, or when the worktree is not owned by the current session. Claude Code words those cases as `Worktree kept: a <kind> is still running`, `Worktree kept: teammates that started there` and `Worktree kept: this session doesn't own it`.